**Q: What value should a tool function return to tell Claude's tool runner "not finished yet, check back later"?**

No such value exists. A function executed by the SDK tool runner (beta) can't return a result saying that the tool is still running. It returns its result as a string or, depending on the SDK's tool signature, as content blocks, and Claude waits for that result.

The behavior you're describing comes from async tools, a Messages API feature in which Claude continues working during a slow tool call. The runner doesn't support it, and you can't rebuild it from inside a tool function. Calls to the feature's wait tool also fail there, with an error like `Error: Tool 'wait' not found`. Write the tool-use loop yourself to use async tools.